**Forum thread: `helm upgrade` can't find SandboxTemplate**

**Post.** We run self-hosted Claude Managed Agents on GKE. The cluster upgraded before we finished moving to the `v1beta1` Agent Sandbox API. Now `helm upgrade` on the sandbox chart stops with `no matches for kind "SandboxTemplate"`. Is that the same problem as `failed to convert object version`?

**Answer.** They have separate causes. The conversion message shows up in the dispatcher's log while a resource type still records `v1alpha1`, and no sandbox starts or resumes meanwhile. Your error means GKE removed `v1alpha1` before you switched that environment, so its sandbox chart needs a reinstall. Wait until the cluster stops listing `v1alpha1`, meet the move's requirements, and rehearse on staging if possible. After editing the sandbox values file, run this from the top directory of your server's release archive:

```bash
kubectl -n cma delete sandboxtemplates,sandboxwarmpools --all
kubectl -n cma delete secret -l owner=helm,name=cma
helm install cma kubernetes/chart --namespace cma -f cma-values.yaml --wait
kubectl -n cma rollout restart deployment
```

Swap in your own namespace, values files, `--set` options, and release name, including the one in `name=cma`.

**Follow-up.** Will we lose running sandboxes?

**Answer.** Sandboxes, volumes, and network policies are kept. Helm's history is erased, and no session gets a sandbox until the reinstall completes, so plan for downtime.

**Follow-up.** The install failed halfway. Should I `helm uninstall` and try again?

**Answer.** No. That command deletes the sandboxes' network policies. Correct whatever caused the failure and repeat the same step.